For a new Claude Enterprise MCP tunnel install, the forward proxy work comes before the Helm or Docker Compose setup, so there may be no `values.yaml`, `docker-compose.yaml` or `.env` to edit when your images with the proxy's certificate authority (CA) are ready. In that case, write down two values per image, its repository and its digest, and change no files. That record is all that the digest pinning step asks of an install whose files don't exist yet.